Darnell, the founder of a small scheduling app, has typed "get my numbers" into Claude in Chrome and pauses before sending it. His dashboards hold dozens of charts across two tools, and he needs only a handful for a weekly update.

A metrics prompt for the Claude in Chrome extension should specify which metrics matter and which tool each comes from, and it can also state the output format. After logging into both tools in Chrome, Darnell writes:

```
Pull my weekly metrics from both my Amplitude and Mixpanel open tabs.
From Amplitude: weekly active users (past 4 weeks), new signups
(this week vs. last week), Day 1/7/30 retention.
From Mixpanel: feature adoption rate, onboarding conversion rate,
top 5 events by volume this week.
Output: Format as a summary I can paste into our weekly product update.
```

Claude handles the navigation and extraction from there.